Helena by Enrich Labs is a plugin listed in the Claude marketplace. Its listing carries the tagline "Your AI marketer for paid ads, SEO, email, social, and analytics", where SEO means search engine optimization. The plugin connects Claude to Helena, which the listing describes as an autonomous AI marketing agent. That agent plans and executes growth marketing across the user's connected channels, and it does so from a single chat.